**Want Claude to add several charts to Better Stack in one go. Which skill in the plugin handles that?**

That would be dashboard-builder. In the Better Stack plugin from the Claude marketplace, dashboard-builder is the guide for building Better Stack dashboards, and it is meant to be loaded in two cases: when a user asks to create a dashboard, or when a user asks to add multiple charts in Better Stack. Your request is the second case. For the details of chart types, units and settings, the plugin has a separate reference skill named chart-generation.